**`.addVaultId(...)` and `authorizationToken` in GitHub integration**

`.addVaultId(vault.id())` attaches a vault to a Claude Managed Agents session when called on the Java `SessionCreateParams` builder in the beta sessions API. A vault is a credential store, and for GitHub integration it keeps the GitHub MCP credential. The mounted repository does its own authorization through a field on the resource itself: `authorizationToken`, which takes a GitHub token such as a `ghp_...` value.

```java
// Fragment of a SessionCreateParams builder chain
.addVaultId(vault.id())
.addResource(BetaManagedAgentsGitHubRepositoryResourceParams.builder()
    .url("https://github.com/org/repo")
    .mountPath("/workspace/repo")
    .authorizationToken("ghp_your_github_token")
    .build())
```